**How to size up a Synapse dataset with the Synapse.org plugin for Claude**

The Synapse.org plugin in the Claude marketplace is meant to help you learn what is in a scientific dataset before you download it. These steps cover what to read and what the plugin can show you.

1. **Read the data handling policy for your account.** When you use an MCP server with Claude, the Synapse.org listing asks you to review Anthropic's data handling policies so that you understand how your data is processed. One set covers consumer accounts and another covers commercial accounts.

2. **Know the tools.** The plugin gives Claude five of them: `search_synapse`, `get_entity`, `get_entity_children`, `get_entity_annotations` and `get_entity_provenance`.

3. **Find your way through the project.** Synapse projects have hierarchies, and the plugin lets you navigate them to reach the dataset that interests you.

4. **Look at the descriptive details.** Ask for the dataset's detailed metadata, which is the information describing it, and for its provenance, which is the record of its origins. Together they help you understand the dataset's contents ahead of a download.

5. **Check the rules that apply to you.** According to the listing, you remain responsible for complying with any data use restrictions and with the Synapse Terms of Service, which are at https://www.synapse.org/TrustCenter:TermsOfService.